**Which AWS identity needs access to the guardrail**

Whichever identity signs a Bedrock upstream's requests in the Claude apps gateway also needs permission on the Amazon Bedrock guardrail attached to that upstream. With `assume_role` configured, the signer is the role given in `role_arn`; without it, the gateway's own AWS principal signs. After adding a `guardrail` block in `gateway.yaml`, a feature of gateway servers on Claude Code v2.1.281 and up, give that signer `bedrock:ApplyGuardrail` on the guardrail.